An event router that splits every Claude Managed Agents event type on a dot, or that stores each event under its own `id`, will meet two types that fit neither assumption once live previews are enabled on a stream. Their names do not follow `{domain}.{action}`, which all other types do. Neither has its own `id` or `processed_at`, and neither can be fetched later, since they exist only on the live stream and are absent from `GET /v1/sessions/{id}/events`. The two types are the preview events `event_start` and `event_delta`.